If a project's information lives in Jira and Confluence, Claude in Claude Code can be given access to both through a single Model Context Protocol (MCP) server. MCP servers are the means by which Claude Code connects to external services and gains new abilities. The existing server that opens Confluence and Jira to Claude is mcp-atlassian.